Whatever went wrong with a file operation, the report to Claude is built the same way. Send a user-role message, and place in it a block that identifies the failed call by ID, describes the problem in text and sets the error flag.

```json
{
  "role": "user",
  "content": [
    {
      "type": "tool_result",
      "tool_use_id": "toolu_01A09q90qw90lq917835lq9",
      "content": "Error: No match found for replacement. Please check your text and try again.",
      "is_error": true
    }
  ]
}
```

The ID goes in `tool_use_id`, the text in `content` and the flag in `is_error`. That block is the `tool_result` for a failed call of the Claude API's text editor tool, `str_replace_based_edit_tool`.